Maven and Gradle both need three values to pull in the SDK for a Java app on Claude Managed Agents (beta). In a Maven `<dependency>`, `groupId` is `com.anthropic`, `artifactId` is `anthropic-java`, and `version` is `3.27.0`, the release that the Managed Agents quickstart uses. Gradle joins those values into one string that identifies the Anthropic Java SDK:

```kotlin
implementation("com.anthropic:anthropic-java:3.27.0")
```